**Two-second cues and ISO-stamped text lines in Zoom transcripts**

Two seconds is the length given to every VTT and SRT cue, because the end time is always the start plus 2000 milliseconds. Start times for those cues count from the first transcript segment's timestamp. The plain-text transcript works differently: each line opens with an absolute ISO timestamp in square brackets, followed by the speaker and text. This mix of relative and absolute timing belongs to the multi-format transcript example, written with `@zoom/rtms`, in the RTMS skill of the partner-built Zoom plugin.

```javascript
const endTime = relative + 2000;
const txtLine = `[${new Date(timestamp).toISOString()}] ${userName}: ${text}\n`;
```